**`prompt_cache.last_miss_cause` in the Claude Code status line**

`last_miss_cause` is an object inside `prompt_cache`, part of the JSON that Claude Code sends on stdin to a status line script. The status line is the customizable bar at the bottom of Claude Code. This object reports what Claude Code identified as the likely cause of the most recent prompt cache miss, where a miss is a request that re-processed content the cache already held. The field requires Claude Code v2.1.260 or later, and it can be `null`, so read it with a fallback.

```bash
input=$(cat)
echo "$input" | jq -r '.prompt_cache.last_miss_cause // empty'
```